**What's the URL for updating a Claude user profile on Google Cloud?**

*We're on Google Cloud (Anthropic managed). Where do I send a profile update, and what goes in the Authorization header?*

Send the beta Update User Profile request to `claude.googleapis.com`, with your project in the path. The bearer token comes from `gcloud auth application-default print-access-token`:

```bash
curl https://claude.googleapis.com/v1/projects/$ANTHROPIC_GOOGLE_CLOUD_PROJECT/locations/global/claudeOrganization/invoke/v1/user_profiles/$USER_PROFILE_ID \
    -H 'Content-Type: application/json' \
    -H 'anthropic-version: 2026-10-21' \
    -H "Authorization: Bearer $(gcloud auth application-default print-access-token)" \
    -d '{
          "external_user_details": {
            "account_status": "suspended"
          }
        }'
```

The location segment is `global`, and the `/v1/user_profiles/$USER_PROFILE_ID` path follows `claudeOrganization/invoke`. `$USER_PROFILE_ID` is the `uprof_...` ID of the profile. The body shown marks the account as suspended, and any field you don't send keeps its stored value.